**Q: Windows user here. The certificate commands for the MCP tunnel look like shell scripts for another OS. What am I supposed to do?**

The OpenSSL commands shown in the mcp-tunnels plugin's `/create-docker-mcp-tunnel` command are written for Linux and macOS. They generate the CA (certificate authority) and the server certificate that mcp-proxy, Anthropic's proxy, uses to terminate the tunnel's inner TLS handshake.

For Windows, Anthropic's MCP tunnels quickstart also has a Windows PowerShell variant of this step. The command tells Claude to offer that variant if you are on Windows.